Tomás teaches an evening web development course and is copying parts of a sample project into a handout. He has taken files from `lib/` and `setup/` and wonders whether one set of terms covers everything he copied.

He is working from the Claude Managed Agents assistant-ui quickstart in the anthropics/claude-quickstarts repository, and its `NOTICE.md` splits the code in two. The quickstart's own code is `app/`, `lib/`, `setup/` and `components/tool-uis/`, and it follows the license at the root of the repository. The assistant-ui copy-in components, third-party code added by assistant-ui's command, are MIT-licensed.

One file inside `lib/` needs attention: `lib/utils.ts` is listed among the MIT-licensed assistant-ui components, although `lib/` is listed as the quickstart's own. Tomás reads the root license for `setup/` and the other `lib/` files, and includes the MIT copyright and permission notices if he copies `lib/utils.ts`.